**Thinking once versus thinking between tool calls**

Interleaved thinking is the reasoning that Claude does between tool calls on Claude Platform. Once a tool has returned, Claude can consider the result before it calls another tool or writes its answer. Without interleaving, Claude thinks a single time, at the opening of its turn. With it, every tool result is another chance to think.

An invented inventory case shows the difference. A user asks whether product MUG-7 will sell out before a reorder lands. Claude thinks, calls a `get_record` tool for MUG-7, and learns that stock is 140 and that weekly sales were 20, 35, and 61.

In the think-once path, Claude immediately looks up supplier SUP-2, finds a lead time of 2 weeks, and answers that stock should last those 2 weeks. In the interleaved path, Claude first notices that sales are climbing, so an average would be too low. It makes the same supplier call, then reasons that 2 weeks of such growth need more than 140 units. Its answer is that the product is likely to sell out in the second week.

Both paths made the same two calls. Chaining tool calls works whether or not thinking is interleaved, and the feature changes only where the thinking appears. The gain is that an agent can revise its plan to fit its findings instead of carrying out the plan it began with.

Thinking does not have to follow every result. Interleaved thinking belongs to adaptive thinking, in which Claude itself judges whether a given result deserves more thought.